One job for a turn-scoped reminder, a system message that the model receives for one turn, is encouraging Claude to batch independent tool calls. In a Claude Messages API tool loop, append this after the `tool_result` message:

```json
{
  "role": "system",
  "clear_at": "next_user_message",
  "content": "First privately list what you need next; then request every item that doesn't depend on another's result in this one response."
}
```

The next round of tool results clears it. The feature is in beta and needs the `mid-conversation-system-clear-at-2026-08-21` header. Claude Sonnet 5.5 might ignore a reminder that follows every tool result, so use it less often there.